Before a release meeting, Sofia, a tech lead at an online bookshop, wants a quick look from her terminal at how many revisions the shop's recommendation agent has. It is a Claude Managed Agents agent on Amazon Bedrock, and she would rather not write a program for one check.

A single curl call to the beta List Agent Versions endpoint for Amazon Bedrock does it:

```bash
curl https://bedrock.$AWS_REGION.amazonaws.com/anthropic/v1/agents/$AGENT_ID/versions \
    -H 'anthropic-version: 2026-10-21' \
    -H 'anthropic-beta: managed-agents-2026-04-01' \
    --aws-sigv4 "aws:amz:$AWS_REGION:bedrock" \
    --user "$AWS_ACCESS_KEY_ID:$AWS_SECRET_ACCESS_KEY" \
    -H "x-amz-security-token: $AWS_SESSION_TOKEN"
```

Sofia first sets five environment variables: `AWS_REGION`, `AGENT_ID`, `AWS_ACCESS_KEY_ID`, `AWS_SECRET_ACCESS_KEY` and `AWS_SESSION_TOKEN`. The versions arrive in `data`. The call sets no `limit`, so a page holds at most 20 results, and a `next_page` cursor in the response means that more remain.